No case is marked closed in a law clinic's handoff document until the professor has signed off on its case-closing memo. Other handoff memos are reviewed more or less formally depending on the supervision style the clinic chose, but this requirement holds "regardless of supervision-style choice", the lighter-touch style included. The rule comes from `/semester-handoff`, the end-of-semester skill in the legal-clinic plugin that Anthropic publishes in its claude-for-legal repository.